**Any member with some admin access should be able to switch on Inference hooks, right? We're planning who owns the rollout.**

No. Inference hooks, the feature that sends governed prompts to your organization's AI security server for an allow or deny verdict before inference runs, are configured in claude.ai by someone holding the `organization:manage` permission. Just two roles carry that permission: Owner and Primary owner. A developer can build the AI security server, but one of those two roles has to do the configuration. Check your organization type before assigning anyone, too, because Inference hooks are available only to Claude Enterprise organizations.